# Choosing how a Claude Code Elicitation hook declines a request

An Elicitation hook runs when an MCP server asks for user input during a Claude Code task. It can refuse the request in three ways, and the server receives an identical `decline` from each. The differences lie in what the hook prints and which Claude Code versions honor it.

**Return a decline action** when the hook already builds JSON responses. Exit 0 and print:

```json
{
  "hookSpecificOutput": {
    "hookEventName": "Elicitation",
    "action": "decline"
  }
}
```

This form is also the one to adapt when the server should get `cancel` rather than `decline`: change the value to `"action": "cancel"`.

**Exit with code 2** when the script should refuse without producing JSON. The exit code wins over the output, because Claude Code disregards any `hookSpecificOutput` that the same hook printed. A script that prints an `accept` and then exits 2 has declined.

**Print a top-level `"decision": "block"`** as the third route. The block takes precedence over an `action` in the same output, so combining it with `"action": "accept"` still sends `decline`. Check your version before relying on it. From v2.1.105 until the fix in v2.1.284, Claude Code ignored a top-level `decision` from both `Elicitation` and `ElicitationResult` hooks.

None of the three routes carries an explanation. Claude Code doesn't display the hook's stderr or its `reason`, so the user and the MCP server are both left without the cause of the refusal. Writing a message to stderr before `exit 2`, or adding a `reason` next to the block, doesn't change that.